**How exactly does the SDK decide whether an upload path is OK, and whose disk is it looking at?**

With the file policy shipped for the browser toolset (`BetaLocalFilePolicy` in Python, `BetaNodeFilePolicy` in TypeScript, both beta), the SDK resolves each upload path, following any symlinks, and refuses a path that ends up outside the upload roots, the directories you listed in `upload_roots` (`uploadRoots`). A link inside a root that points elsewhere is therefore refused.

The disk in question belongs to the process that runs the SDK. That means the policy protects only a browser sharing that process's filesystem. A remote browser on another machine gets no protection from it and needs the separate setup for remote and hosted browsers.